Mireille maintains a travel assistant that searches the web, calls her own weather function, and then answers. She can see timings from her own code, but she wants one picture that also shows what happens on Anthropic's side.

OpenTelemetry tracing for Claude provides it. The Claude SDK emits spans (timed steps) in her process, and the Claude API sends its own spans to a telemetry destination registered in the Console. Both halves are in beta, and API spans exist on the Claude API only. With both active, the trace of the SDK's tool-runner loop nests this way:

```
weather_question                      INTERNAL (yours)
└── anthropic.messages.tool_runner    INTERNAL (SDK)
    └── anthropic.messages.create     CLIENT (SDK)
        └── anthropic.messages.create SERVER (API)
            ├── anthropic.model_request       INTERNAL
            ├── anthropic.tool_use web_search INTERNAL
            └── anthropic.model_request       INTERNAL
```

Every further CLIENT request span under the tool runner gets its own SERVER child with the same name, holding that request's model runs and server tools.